Text placed in `deny_message` is surfaced back to the agent in Claude Managed Agents, so the model learns why its tool call was refused. The field is part of the `user.tool_confirmation` event, is optional, and is used only when `result` is `'deny'`. A TypeScript client rejecting a call and explaining the reason sends:

```ts
await client.beta.sessions.events.send(session.id, {
  events: [{
    type: 'user.tool_confirmation',
    tool_use_id: event.id,
    result: 'deny',
    deny_message: 'Run the tests before publishing the build.',
  }],
})
```